**Why does this helper hit the disk on every call?**

*Reviewing a Sign in with Claude PR in Python. I want to add a cache decorator to this:*

```python
import os
from pathlib import Path


def client_assertion() -> str:
    return Path(os.environ["CLIENT_ASSERTION_FILE"]).read_text().strip()
```

Leave the decorator off. The function returns the client assertion, a short-lived JWT from your identity provider that authenticates your app to `auth.claude.com`. The file holding it rotates, which is why the function reads it fresh each time it's called. A cached return value would keep serving the earlier contents after a rotation.

While you're reviewing, check the deployment config too: `CLIENT_ASSERTION_FILE` must be set to the path of the file that contains the JWT, and not to the JWT string. Sign in with Claude is in beta.